**Letting an agent list project files through a local MCP server**

For a prompt like "List files in my project", a Claude Agent SDK agent can use a Model Context Protocol (MCP) server that runs as a local process. The directory handed to that process should be the session's working directory, and a path that doesn't exist keeps the server from starting. The process is defined by `command` and `args` inside `mcpServers` (`mcp_servers` in Python), here launching `@modelcontextprotocol/server-filesystem` with `npx`.

```python
from claude_agent_sdk import ClaudeAgentOptions

options = ClaudeAgentOptions(
    mcp_servers={
        "filesystem": {
            "command": "npx",
            "args": [
                "-y",
                "@modelcontextprotocol/server-filesystem",
                "/Users/me/projects",
            ],
        }
    },
    allowed_tools=["mcp__filesystem__*"],
)
```